The new Claude experience combines chat and Claude Cowork. It is rolling out to Pro, Max, and Ultra plans. On Team and Enterprise plans, it is available in organizations where **Chat and Cowork unified** is turned on. A Team or Enterprise organization that has not turned this on keeps chat and Cowork as separate options.